A biologist who wants to analyze their own sequencing data, or a core lab that needs to batch process samples, can do that work in conversation with Claude. Single cell genomics workflows are created and managed through the chat itself, and spatial analysis becomes conversational as well. The feature behind this is the 10x Genomics integration, which runs as a desktop extension inside the Claude Desktop App and works with a 10x Cloud Analysis account.